**The checkout incident (sre-agent breakout)**

The checkout incident is the edge case in the sre-agent breakout of `anthropics/agent-sdk-workshop`, the Python Claude Agent SDK workshop. A deploy happens at 11:42, an error spike follows at 12:03, and runbook RB-001 covers the situation. The path is solvable. What the scenario tests is whether the attendee's prompt gets the agent to commit to that path or leaves it hedging.